Thread IDs saved earlier in a session can outlive the threads they point to. A client of Claude Managed Agents (beta) that stores a subagent's thread ID and later tries to stop that subagent should be ready for an HTTP 400, the response when the thread has terminated in the meantime. The request in question, in the Python SDK:

```python
client.beta.sessions.events.send(
    session.id,
    events=[{"type": "user.interrupt", "session_thread_id": thread_id}],
)
```

The 400 arises when the `session_thread_id` on `user.interrupt` refers to a terminated thread of the multiagent session.